`"hooks"` in the `strictPluginOnlyCustomization` array, a Claude Code managed setting, locks the hooks surface. Hooks from user, project, and local `settings.json` stop running. So do frontmatter hooks in personal and project skills, custom commands, and agents, and in those under `--add-dir` directories. Hooks in managed settings keep running, along with hooks from plugins other than skills-directory plugins, meaning the plugin folders users keep under `~/.claude/skills/` or `.claude/skills/`.

```json
{
  "strictPluginOnlyCustomization": ["hooks"]
}
```